Custom visuals, the inline diagrams and charts that Claude generates on web and desktop, are a beta feature, so their quality and complexity vary. Claude may also not choose to generate a visual when the user expects one. If the response arrives as text and a visual was wanted, the remedy is to rephrase the request, for example "show me a diagram of how this works" or "chart this for me."